The Fulfil connector for Claude scopes access to the person asking. Each request runs as the signed-in user over OAuth, an authorization protocol, and carries that user's permissions, model access and record rules in Fulfil, the e-commerce ERP. According to the Claude marketplace listing, "Claude can't see or change anything that user couldn't already see or change in Fulfil."